# On-call handoff notes: tool call traffic on the Inference hooks server

These notes are for whoever takes over the AI security server, the HTTPS service that returns allow or deny verdicts for our Claude Enterprise organization's Inference hooks.

**What arrives.** When Claude produces tool calls, Anthropic posts one frame with `type` set to `"tool_call"` that lists them. It lands on the endpoint that prompt frames (the requests carrying the conversation transcript) use, and its headers, signature and top-level fields follow the same scheme.

**"Can you block only the second call?"** No. A verdict applies to the whole frame. If a frame lists three calls and one of them must be stopped, the deny covers all three.

**"Claude used a tool and nothing shows up."** This can be normal. Some tool calls might be left out of the frame, and a response made up only of such calls generates no tool call frame.

**"There are more frames than I expected."** Code that Claude runs in the code execution tool can call tools as well. Anthropic sends those calls in separate tool call frames before they run.

**"Where is the output?"** A tool call frame carries arguments and no results. Search later prompt frames, because a result gets to us only when it is sent back to Claude, normally as a `tool_result` block. For Claude Code and Cowork, also check `text` blocks in `user` messages, where a result can land if it arrived while Claude was busy with something else. Some results are swapped for a placeholder or omitted.

**Recurring duty.** The server logs the `tool_name` and `tool_info` values it receives. Review that log on a regular schedule and compare it with the rules, so that they are checked against our real traffic.